**Claude on Google Cloud and Microsoft Foundry from Ruby**

Besides `Anthropic::Client`, the Anthropic Ruby SDK supplies dedicated classes for cloud platforms that offer Claude. This passage covers the Google Cloud and Microsoft options.

Google Cloud has two offerings with nearly identical names, separated by who manages them. Claude Models on Google Cloud (Google managed) is reached through `Anthropic::VertexClient`. Claude Models on Google Cloud (Anthropic managed) is reached through `Anthropic::GoogleCloudClient`. Both classes depend on the `googleauth` gem, so the dependency list doesn't reveal which offering an application uses. The class name does.

The Anthropic-managed client is in beta and is distributed with the main `anthropic` gem. Its workspace ID can be handed to the constructor as `workspace_id:` or supplied through the `ANTHROPIC_GOOGLE_CLOUD_WORKSPACE_ID` environment variable.

Microsoft Foundry is served by `Anthropic::FoundryClient`, which also lives in the main gem. Its constructor takes `resource:` together with a credential. That credential is either `api_key:` or, for authentication through Microsoft Entra ID, `azure_ad_token_provider:`. An application can instead set two environment variables, `ANTHROPIC_FOUNDRY_RESOURCE` and `ANTHROPIC_FOUNDRY_API_KEY`.

In the example below, `resource`, `api_key` and `workspace_id` are values that the application has loaded from its own configuration.

```ruby
foundry = Anthropic::FoundryClient.new(
  resource: resource,
  api_key: api_key
)

google = Anthropic::GoogleCloudClient.new(
  workspace_id: workspace_id
)
```

The first object targets Foundry with key authentication. The second targets the Anthropic-managed Google Cloud offering, and the application needs `googleauth` installed to use it.